**An MCP server skipped with a request to rename it**

If Claude Code doesn't load one of your configured MCP (Model Context Protocol) servers and warns you to rename it, or if `claude mcp add` refuses a name with an error, the name may collide with a built-in server. Pick a different one to fix it. Among the names held for built-ins are `Claude Preview` and `Claude Browser`, two names for the server behind the desktop app's preview pane, along with `computer-use`, `claude-in-chrome`, and `workspace`. Claude Code calls these reserved names.